**Q: New admin here. One person says a feature is greyed out, and another signs in to Claude and just lands on settings. What's going on?**

On Claude Enterprise plans, a restricted capability appears greyed out or hidden, and the message tells you why. "This feature is disabled for your organization." means the feature is off at the organization level, where no custom role can grant it. "Contact your admin to request access to this feature." means the member's custom roles don't grant it. Your second person most likely has roles that grant no product access at all; such members land on their settings page at sign-in with no products available. Give one of their groups a custom role that grants a product enabled for the organization.